Marisa maintains an open-source mapping library. Months ago she set up a GitHub workflow that lets Claude answer questions on pull requests, and now she has heard that a new major version is out. Before touching a setup that works, she wants to know whether she will have to rebuild everything.

The document for her case is the migration guide at `docs/migration-guide.md` in the anthropics/claude-code-action GitHub repository. It covers moving Claude Code Action, the GitHub action that runs Claude Code on PRs and issues, from v0.x to v1.0. According to the guide, v1.0 introduces intelligent mode detection and simplified configuration "while maintaining backward compatibility for most use cases." That wording says most, not all: the guide also lists breaking changes, a set of deprecated inputs with their replacements. Marisa should compare her workflow file with that list before upgrading.